# Configuration review: file settings for Claude Desktop on 3P

The change below adds Google's Drive server, behind a company gateway, as a managed MCP server (a connector deployed to every device). Its author wants uploads and @ file picking on, and no files saved from Drive.

```json
{
  "mcpFileMentionsEnabled": true,
  "mcpFileDownloadsEnabled": false,
  "mcpPersistentAlwaysAllowEnabled": false,
  "managedMcpServers": [
    {
      "name": "drive",
      "transport": "http",
      "url": "https://drive-gateway.example.corp/mcp",
      "oauth": true,
      "mcpFileUploadsEnabled": true
    }
  ]
}
```

**Comment 1: misplaced key.** `mcpFileUploadsEnabled` belongs outside any server's entry, beside `mcpFileDownloadsEnabled`. Neither key is a per-server switch. Each applies to all the `http` entries in `managedMcpServers`, so moving it out also turns on uploads for any other `http` entry added later.

**Comment 2: downloads off doesn't stop every save.** Some tools return a file inside their result, as a Google Drive download or a Gmail attachment does. Claude saves that file even with `mcpFileDownloadsEnabled` off, and asks no separate question about it. Add a `toolPolicy` to the entry and set the tool that returns the file to `ask` or `blocked`.

**Comment 3: @ will list nothing.** `mcpFileMentionsEnabled` (Claude Desktop 20.12914.0 or later) shows no files while `mcpPersistentAlwaysAllowEnabled` is `false`. When you write the `toolPolicy` from comment 2, remember that `ask` or `blocked` on the server's search tool empties the list too.

**Comment 4: approvals will be short.** In Claude Desktop 19.56994.0 or later, `mcpPersistentAlwaysAllowEnabled: false` limits a user's file approval to the session. Without that value, the approval stays until the user disconnects the server, or an administrator removes the entry or changes its `url`. Moving the gateway to a new address therefore ends existing approvals.